On a cargo port's operations assistant, the most relevant functions depend on the shift: crane functions by day, gate functions overnight. The developer wants functions loaded on demand but would like the port's own code to decide what counts as a match.

Claude Platform allows that. The tool search tool runs server-side, where the API performs the search with one of two variants: `tool_search_tool_regex_20251119` for regex patterns or `tool_search_tool_bm25_20251119` for natural language queries, both on Claude 4.5 and later models. Those variants search tool names, descriptions, argument names and argument descriptions.

A developer can also implement a custom tool search that runs client-side, in the application. That option suits the port, since the shift rule lives in its own code. A team whose matching depends only on the text of its tool definitions can use the server-side tool.